To test an accounting package, a QA engineer asks Claude Fable 5 for a full year of fictional ledger entries. The file needs roughly 250,000 tokens, so she stitches several responses together and the balances drift at the seams.

Claude Fable 5's maximum output is 128K tokens, the synchronous Messages API limit. A higher ceiling exists in beta on the Message Batches API: the `output-300k-2026-03-24` beta header allows up to 300k output tokens. The models that support it are Claude Opus 5.5, Claude Opus 5, Claude Sonnet 5.5, Claude Sonnet 5, Claude Haiku 5.5, Claude Opus 4.8, Claude Opus 4.7, Claude Opus 4.6 and Claude Sonnet 4.6. Claude Fable 5 is not among them. To get the ledger in one response, she picks one of those models, submits the request as a batch, and includes that beta header.